**We deny `Create*`, `Update*` and `Delete*`. Telemetry destinations are frozen, right?**

No. On Claude Platform on AWS, an IAM policy denying `aws-external-anthropic:Create*`, `Update*`, or `Delete*` still lets a principal add workspaces to telemetry destinations and remove them. Those actions begin with `Add` and `Remove`, so the wildcards miss them. The test action begins with `Test` and falls outside the patterns too.

To shut every write route under `/v1/organizations/telemetry_destinations`, deny all six actions by name:

```text
aws-external-anthropic:CreateAccountTelemetryDestination
aws-external-anthropic:UpdateAccountTelemetryDestination
aws-external-anthropic:DeleteAccountTelemetryDestination
aws-external-anthropic:TestAccountTelemetryDestination
aws-external-anthropic:AddTelemetryDestinationWorkspace
aws-external-anthropic:RemoveTelemetryDestinationWorkspace
```